**Q: I remember `messages.parse()` in the Anthropic Python SDK taking `stream=True`. Did v1 take away a working feature?**

It took away the argument, but nothing that worked. Version 1 of the Anthropic Python SDK removed `stream` from both `messages.parse()` and `beta.messages.parse()`. The `parse()` helper, which parses the result into the class you give as `output_format`, always performs a non-streaming request. In `0.x`, a call like this one would crash:

```python
client.messages.parse(..., output_format=Order, stream=True)
```

If you don't need streaming, delete `stream=True` and keep calling `parse()`. If you do need it, switch to the streaming helper `client.messages.stream(..., output_format=Order)`, which supports the same structured output types.